**Why polling windows for new projects should overlap**

A poller that begins each request exactly where the last one ended can miss a project, since a new project may show up in the list behind ones an earlier poll already delivered. The remedy has two parts: move the window's start to well before the previous poll began, and drop repeats by comparing `id` values. This advice applies to the `created_at.gte` and `created_at.gt` filters of `GET /v1/compliance/apps/projects` in Anthropic's Compliance API.